**Briefing for a group lead: what Binder Gauntlet needs and what it returns**

*What it is.* Binder Gauntlet is a skill for designing and checking de novo miniprotein binders, published in Anthropic's `anthropics/life-sciences` Claude Code marketplace.

*Declared use.* The guide provides a statement in `DECLARED-USE-CASE.md` to paste and adapt. It covers computational design and in-silico screening of binders against named protein targets by protein-engineering and computational-biology staff, with open-source tools on compute that the organisation controls. It commits to "every panel reviewed by a protein scientist before anything is ordered or expressed; no toxins, no pathogen proteins, no patient data." The guide advises tailoring it to the actual targets and team, because a specific statement makes monitoring simpler.

*Installation.* On a GPU machine the user controls (Route A), this takes about 5 minutes: `/plugin marketplace add anthropics/life-sciences`, then `/plugin install binder-gauntlet@life-sciences`, then `/status` to confirm the organisation and `/model <program model id>` to select the model of the organisation's approved program.

*Required inputs.* A run needs three things:

- the target domain's sequence and boundaries, as a UniProt accession, residue range and FASTA
- experimental structures containing the domain, as mmCIF or PDB files from the Protein Data Bank
- a one-page `TOOLS.md` saying where the GPU work runs and how each tool is called

*Requested outputs.* The design brief, the guide's main prompt, asks Claude for `designs.csv` with one row per design, one model file per design in `models/`, `report.md`, the validation dossier `dossier.md` with its per-design CSV, and scripts with their logs in `jobs/`. It asks for candidates to be batched so that each tool run loads a model once. It also asks for an early complete version of `designs.csv`, `models/` and `report.md`, so that a stopped session still leaves a usable panel.